**No dialog appears after an MCP App export**

A user clicks an export button in an MCP App (an interactive UI that an MCP server renders in Claude), no confirmation dialog opens, and the result contains `isError: true`. A refused file is a cause to check first. Claude treats a download request as all or nothing, so one file with a blocked extension such as `.exe` stops every other file sent with it. The value `isError: true` doesn't identify the cause, since it also results from a user canceling, among other cases. The absent dialog is the cue to inspect the file names passed to `app.downloadFile` (`@modelcontextprotocol/ext-apps` 1.1.2 or later).